**Shrinking a long message thread without opting into another beta: possible?**

Possible, by writing the summary yourself. Message threads (beta, header `message-threads-2026-08-12`) are append-only, so earlier turns of an existing thread can't be overwritten with something shorter. Compacting means starting a new thread from a summary. Produce the summary in your code, put it in an ordinary message, and send it in a new request with `"thread": {"type": "create"}` along with `system` and `tools`. No beta header beyond the threads one is needed, and the approach works on every model and platform that supports threads. Later turns continue from the new response `id`.